Picture an automated dependency upgrade that should end with a pull request waiting for human review. In Claude Managed Agents (beta), mounting the repository covers the early work: the agent modifies files in the clone and pushes its branch via `bash`. The mount cannot generate the pull request, so the agent must also be connected to the GitHub MCP server. With that access in place, it completes the job by calling the MCP tool `create_pull_request`.